**Three moments at which a Claude Platform on AWS setup can fail**

Mistakes on Claude Platform on AWS, the Anthropic-operated service with AWS authentication and billing, show up at different points, and the point narrows down the cause.

*At client construction.* The SDK client needs a region and a workspace ID. This Ruby line (after `gem install anthropic aws-sdk-core`) passes only one:

```ruby
client = Anthropic::AWSClient.new(workspace_id: "...")
```

If `AWS_REGION` is also unset, the line raises an error and nothing is sent over the network. Developers used to `AnthropicBedrock` may expect `us-east-1` to be filled in, but this client has no default region. Adding `aws_region: "..."` or setting the variable resolves it. A missing `workspace_id` throws in the same way. The `ant` CLI is an exception, since it doesn't throw on a missing workspace ID, and `ant auth status` is the way to confirm it.

*At the server's response.* A 403 can only come after construction succeeded and the request reached the server. The workspace ID is therefore present, although it may be the wrong one. The other thing to check is whether the principal, the IAM identity making the call, is missing an IAM action.

*At Managed Agents session creation.* A correctly configured client can still ask for something that this platform doesn't allow. Creating a session that attaches a memory store on a self-hosted environment is rejected at that step. Sessions on cloud environments attach memory stores normally.